To pick winners for a monthly "most active Claude user" shout-out, a design agency's script counts activity records per person. The developer wants to exclude memory events that came from a move Anthropic carried out rather than from anything an employee did.

The Compliance API Activity Feed makes part of this easy. On September 28, 2026, it began recording a `system_actor` on memory activities from Anthropic's bulk migration off the legacy memory experience, with the actor's `service` set to `memory-migration`. The script can skip every activity that carries this combination.

The filter is incomplete for older data. These memory activities used to have a `user_actor` for the user who owns the memory, and the change did not relabel activities that were already recorded. Migration records from before the switch still point to the employee, so counts for that period can include them.